**Anthropic Go SDK 2.0.0**

Version 2.0.0 of the Anthropic Go SDK (anthropic-sdk-go) was released on 2026-10-21. It added support for the new API version 2026-10-21, and that change was marked as breaking. The release also extended the call that lists spend limits in two ways: it added a `workspace_id` filter, and it added the `usage_tier` scope type. The release before it was 1.84.0, dated 2026-10-20.